AngelList MCP (Model Context Protocol) is presented in AngelList's Claude marketplace listing as an answer to slow lookups. The listing says fund managers spend too much time on lookups that should be instant, and names capital call status, LP holdings, valuations and documents, where LP means limited partner. With AngelList MCP, it says, LP questions get answered on the spot, and workflows that used to take an email chain are handled in a single prompt.